**Handover note: taking over Agent Skills tooling written in several languages**

You are inheriting tools that manage custom Agent Skills, the folders of instructions, scripts, and resources that extend Claude. All of them have left the `skills-2025-10-02` beta.

**Finding the Skills calls.** One search pattern won't cover the repository, because each Claude SDK spells the namespace its own way. In C# and Go files, look for `client.Skills` and `client.Beta.Skills`. Java and Rust use method calls, `client.skills()` and `client.beta().skills()`. PHP uses `$client->skills` and `$client->beta->skills`.

**Reading a beta namespace call.** On SDK releases that dropped the old header, such as C# 12.44.0 and Java 2.59.0, the beta namespace is how beta names are passed for Skills features that are in beta. The names appear under `betas`, written `Betas` in C# and Go, `.addBeta()` in Java, and `.add_beta()` in Rust.

**Answering a retention question.** Agent Skills fall outside ZDR (Zero Data Retention) arrangements. Both the Skill definitions that the tools upload and the execution data from running them are retained under Anthropic's standard data retention policy.

**Finding out who called the Skills API.** The answer depends on the platform, and the provider's logs must be turned on. For Claude Platform on AWS, that means AWS CloudTrail data events. For Claude Models on Google Cloud (Anthropic managed), it means Data Access logs in Cloud Audit Logs. Those Google Cloud logs can miss what someone does in the Claude Console. To see Console actions, turn on the Compliance API and consult its Activity Feed, which records only from the time the Compliance API is on.